**Q: Getting `agent_model_required` when creating a Claude Managed Agents session. I set the model to null in my overrides, figuring it would fall back to a default. What's wrong?**

A null model doesn't trigger a fallback. In an `agent_with_overrides` object, the form of the `agent` parameter that adjusts configuration for one session, `null` means "clear this field", and `model` can never be cleared. Sending `model: null` returns a 400 error with `agent_model_required`.

You have two valid choices. Remove the `model` key so the session inherits the model from the referenced agent version, or supply the model you want. If your Python code builds the override dict with `"model": None` whenever no model was picked, change it to leave the key out.